Developers keep asking Mei, a release coordinator, whether the build is healthy. She would like one standing page, but she fears a bot that burns money checking constantly.

In Anthropic's On-Call Kit (anthropics/oncall-kit), the default is status on demand: someone asks in the channel and gets an answer grounded in the open incident records. A standing report is opt-in. Installing the optional `weather` skill and routine produces one page compiling open incidents, build health, merge-queue stats and deploy lag.

It is built to be cheap and quiet. Each cycle starts with a fast check of whether a report is even due, which is frequent while a page-severity incident is open and hourly when things are quiet. If it isn't time yet, the cycle exits. An agent that re-investigates and posts on every cycle is explicitly out of scope. The full design is in `skills/weather/SKILL.md`.